# Briefing for a security vendor: the data in Inference hooks

With Inference hooks, a Claude Enterprise organization sends governed requests to an AI security server for an allow or deny verdict. That server is an HTTPS service, and the organization may run it or have its security vendor do so. Developers build it to evaluate each request; the organization's security and compliance teams depend on it for inline enforcement of data policies. The table shows what reaches it. A frame is the content sent for one check.

| Content | Prompt and tool call frames |
|---|---|
| Message text | Visible |
| Tool calls and their results | Visible |
| Text extracted from attachments | Visible |
| System prompts | Never sent |
| Raw file bytes | Never sent |
| Raw image bytes | Never sent |

**File frames (beta).** These come from file checks and contain a file's metadata and sensitivity labels. Your server gets the complete file only after an Owner enables **Send file content**.

**What the hooks system retains.** It holds the hook configuration plus metadata on hook activity, for instance verdicts, timestamps and request identifiers. It makes no copy of prompt or response content. File checks are handled alike: once the verdict is in, neither the file nor its frame is kept by the check, and its records contain no file name, label or content. An upload that the check refuses is not stored.

**What the Claude product retains.** This is a separate matter. Each product stores prompts and responses by its own data retention rules, with hooks on or off. On claude.ai, for example, a blocked message remains in the conversation.